# Worked example: from annual gains to the lot that was sold in TRES Finance

Suppose an accountant using TRES Finance is preparing a tax filing, and an auditor then questions one disposal. The report catalog of the tres-report-advisor skill, part of the TRES Finance plugin for Claude Code, points to two reports.

**Annual figures.** The accountant exports Realized Gains & Losses, API type `EXTENDED_RAW_TRANSACTIONS`, which the catalog calls the go-to report for tax and capital gains. Of its four tabs (Summary Per Asset, Summary Per Year, Summary per Tx Activity, raw_data), Summary Per Year supplies the annual totals at a glance.

**Checking the cost basis.** Besides everything in the Transaction Ledger, the report carries Cost Basis ($), Realized Gain ($), COGS ($), Running Balance (T), Running Balance ($), Inventory Method and ERP Account columns. The accountant verifies COGS (cost of goods sold) per method, sums gains per asset per year for the capital gains reconciliation, and reviews the account columns as an ERP pre-check. Lot-level analysis is another listed use.

**The auditor's question.** When the auditor asks "which specific lot was sold", the catalog treats Cost Breakdown Raw Transactions as essential. This deepest transaction export, `COST_BREAKDOWN_RAW_TRANSACTIONS`, has one raw_data tab holding all the Realized Gains & Losses data plus COGS Lot Date, COGS Lot Price, COGS Lot Quantity, COGS Lot Wallet and COGS Lot TX Hash. With it the accountant checks lot purchase order for FIFO/LIFO (first-in or last-in, first-out) verification, traces which acquisitions were consumed, tracks lots across wallets and presents the full acquisition-to-disposal chain.